**Getting the Bash tool in Claude Code on native Windows**

On a native Windows setup, whether Claude Code can use its Bash tool depends on one extra program. Without it, the shell tool is PowerShell; with it, the Bash tool becomes usable. That program is Git for Windows. Claude Code doesn't require it, so a person content with PowerShell can skip it, although installing it is recommended. Anyone running Claude Code in WSL can leave it out altogether, since WSL setups have no need for it.